Crunched, an AI Excel analyst built on Claude, gathers data from PDFs, images, web sources, third-party financial data providers and customer-specific databases. Anthropic's case study describes two uses. A private equity associate can upload an information memorandum and build a leveraged buyout (LBO) model with drivers and assumptions tailored to the specific case. A consultant reviewing a business model can have Crunched scan all assumptions and assess each as optimistic, realistic or pessimistic, with rationales and verifiable links to sources.